The same artifact `id` can show up on several assistant messages in a Claude Enterprise chat retrieved through the Compliance API's Get chat messages endpoint. That happens because Claude can revise an artifact (a versioned document such as code or Markdown) over more than one turn of the chat. To tell the revisions apart, look at `version_id`, which is new for every revision listed under that shared `id`.